**TheySaid: AI usability testing from a Claude chat**

A usability test examines how people get on with a product and where they run into difficulty. TheySaid, a plugin listed in the Claude marketplace, runs this kind of test with AI testers. Its listing sums up the offer in one line: "Run AI-powered usability tests on any live app, prototype, or design and get actionable insights, all from your chat".

The plugin accepts three kinds of target. The first is a live URL, meaning a product that is already reachable on the web. The second is a Figma prototype. The third is a design built in a tool like v0, Bolt or Lovable; the listing gives these three as examples of such tools. A team can therefore test something that is still a design as well as an app that is running.

What happens during a test is described in TheySaid's own terms. According to its marketplace listing, the AI testers navigate the product under test and surface friction points, the places where a user's progress becomes harder. They then deliver findings in plain language, which the listing says can be acted on immediately.

Getting started does not depend on a prior relationship with TheySaid. No existing account is needed, because the plugin's OAuth flow, the authorization step that connects Claude to the service, handles both sign-up and workspace creation inline. A new user creates the account and the workspace as part of that same flow.